Financial advisors who want to look up client details, manage invitations or review account information from Flourish while working in Claude are the intended users of one Claude marketplace connection. Its listing, titled Flourish Financial, says advisors can explore their client data directly within Claude. The component that provides these abilities is called the Flourish MCP Server.